**Base44 and Claude Fable 5 by the numbers**

These figures come from "Working at the frontier: Why Base44 trusts Claude Fable 5 with their most challenging engineering work," a customer story Anthropic dated July 15, 2026. It featured Yoav Orlev, who joined the vibe-coding platform Base44 as its first employee, became Head of Product, and saw the team build on every Claude model since Sonnet 4.

**Three metrics.** Each new Claude model goes through Base44's evals, tests run across different app types that measure latency, cost, and build errors. The team adds tests such as building a Minecraft clone to check a model's handling of game physics and mechanics.

**Two large jobs given to Claude Fable 5:**

| Job | Time | Result |
|---|---|---|
| Rebuilding the Base44 system prompt | About an hour of back-and-forth questions, then four hours running on its own | 90% to 95% of what the team needed |
| Bringing native mobile app building inside Base44 | Roughly two and a half hours | A working environment, about 90% of what was needed to move to production |

The first job had previously been reserved for Base44's most senior engineers. The team used its A/B testing infrastructure to measure the new prompt and shipped the changes that afternoon. The second job was started by a product manager, who pointed Claude Fable 5 at it.

**Three human steps.** In the workflow the story described, Claude Fable 5 executed the tasks, and Orlev's team reviewed, tested, and approved the code before shipping it.